Model selection and effort are swept together on the eval, the project's quality test, when a Claude API workload runs on a model larger than the task needs. Two cautions go with the sweep. A faster model is not automatically a faster task, so the result has to be measured. Moving to another Claude model is also a migration and should be planned as one.